An investor doing diligence on AI sales tools wants to know whether the choice of model ever decides if a product can ship at all. Mutiny's chief executive has said that it did for her company. Mutiny is a startup whose AI agents build branded pitch decks, deal rooms and business cases for sales reps. For Jaleh Rezaei, its CEO and Co-founder, the upgrade to Claude Opus was an inflection point. "Once we put in Opus, the product worked," she said. "It enabled us to have a public launch." Anthropic's case study of Mutiny notes that the team also rebuilt its core creation experience around an LLM-native data model, so the change involved more than a model swap. Mutiny made Claude Opus its default model in late January 2026.